A research engineer uses a helper agent to read through long experiment logs. Its context grows very large during a run, and he wants that one helper to work with a smaller window before automatic compaction.

The per-agent control is `autoCompactWindow`, an optional number in `AgentDefinition`, the TypeScript Agent SDK type that configures a subagent in code. It lowers the auto-compact window for that agent when it runs as a subagent. The value is a token count of `100000` or more.

```typescript
const logReader: AgentDefinition = {
  description: "Use to read experiment logs",
  prompt: "You read logs and summarize anomalies.",
  autoCompactWindow: 100000
};
```

This example uses the lowest count in the allowed range. Before adding the field, he checks the installed version of `@anthropic-ai/claude-agent-sdk`, because `autoCompactWindow` requires TypeScript Agent SDK v0.3.296 or later.